**Infrastructure for the Stage 6 monitoring loop**

The Stage 6 monitoring loop in Claude Academy's AI-native SDLC playbook uses a detection script that watches a metric and invokes Claude when it leaves its normal range. Its infrastructure has three parts. The first is a metrics store that the script can query, such as Prometheus, the CI system's API or an equivalent. The second is read access to the repository. The third is a way to run Claude Code non-interactively in CI, or the Agent SDK for a service that receives webhooks.